**Choosing a starting model without maintaining a list**

Priya runs IT for an engineering firm that uses Claude Desktop on third-party (3P), where the organization's configuration builds the model picker. She has been hand-editing a list of model IDs only so that new chats begin on Claude Sonnet 5, and the list goes stale whenever her provider adds a model.

In Claude Desktop 20.24353.0 or later, the `defaultModel` key solves this. Priya leaves `inferenceModels` unset, so model discovery keeps filling the picker from the provider's model list, and she names only the starting model:

```json
{
  "defaultModel": "claude-sonnet-5"
}
```

Users still see every model that discovery finds. This approach needs a provider and credential kind that support model discovery. She updates the firm's devices before she deploys the change, because an earlier version doesn't recognize the key.